**A client calls without warning**

A financial advisor is between appointments when a longtime client phones with a question about how his estate is arranged. The advisor has a dozen browser tabs open and knows the answer sits somewhere in a folder of scanned files.

The Wealth.com plugin for Claude is aimed at this moment. Its Claude marketplace listing says an advisor can look up any client in their book, meaning the clients the advisor serves, and pull a complete picture of that client's estate in seconds. The listing puts the benefit this way: "no switching tabs, no digging through PDFs." The speed is Wealth.com's own claim.

With the plugin added, the advisor asks Claude in plain language to find the caller and show his estate. Client lookup and estate snapshots are both among the plugin's listed capabilities.